A maintainer used to asking for extra compatibility coverage on every incompatible change is reviewing a well-documented rename that moves users' stored data along with it. Out of habit she starts typing a request for a new test row, then checks the rules. REVIEW.md in anthropics/terraform-provider-anthropic says that neither of its two allowed cases needs a new `tools/tfcompat` row. Those cases are an error moved from apply to plan and a break that comes with a state migration. A row in the tool's mutation table, `tfcompattest/toy_test.go`, is what reviewers request when CI's `breaking-changes` job missed a break. For the rename, which uses `MoveState` because a resource type changed its name, she drops the request, checks the migration's conditions, and leaves a non-blocking note if they hold.